**`--ssl-revoke-best-effort` on the Claude Code CMD install command**

`--ssl-revoke-best-effort` is the curl flag to add when the download of Claude Code's `install.cmd` on Windows fails with `CRYPT_E_NO_REVOCATION_CHECK` or `CRYPT_E_REVOCATION_OFFLINE`. Rerun the command from a Command Prompt:

```batch
curl --ssl-revoke-best-effort -fsSL https://claude.ai/install.cmd -o install.cmd && install.cmd && del install.cmd
```

Only the command you type needs the flag. If the script's own downloads hit those same errors, it retries them automatically with best-effort revocation checking.